Running a Claude Code agent unattended across multiple sessions calls for something that drives the loop. A wrapper script can do it by repeatedly calling this command:

```bash
claude -p "continue from PROGRESS.md"
```

Alternatively, the `ralph-loop` plugin from anthropics/claude-plugins-official can fill the role. Both pairings are recommended in the README for the long-running primitives config of Anthropic's repository anthropics/cwc-long-running-agents.